Deciding at the outset whether to `fight`, `settle`, `investigate` or `wait` goes together with a short theory of the case. That theory is a single paragraph that sets out our side's story, the other side's story and the pivot fact. The paragraph and the four-way choice together form the initial posture step, step 10 of the `/matter-intake` skill in the litigation-legal plugin of the anthropics/claude-for-legal repository.